A team that uses Claude and wants partner-built tools or services to extend what it gets from Claude has a catalog to search. Every agent and product in it is open to browsing, and each listing lets the team submit a request to buy. Anthropic calls this catalog Claude Marketplace, and it explained the browse-and-request process in a post dated November 4, 2026.